Swapping the advisor model partway through a Claude Fable 5.2 or Claude Mythos 5.2 conversation leads to a 400 error if the request also sends back thinking blocks from before the swap. The advisor tool (beta) is defined in `tools`, and the API's prefix check requires content ahead of a thinking block, tools included, to be unchanged. Starting fresh conversations with the new advisor `model` avoids the failure. To continue an existing conversation by dropping the affected blocks, send the beta header `thinking-binding-controls-2026-08-01` and set `thinking.block_binding.prefix_mismatch_behavior` to `"drop_block"`.